A build engineer named Tomasz has a Claude Code plugin whose settings sit at the top of a markdown file, and his shell script needs only that top block, without the dashed lines around it. The block is YAML frontmatter, and the parsing reference in the plugin-settings skill of Anthropic's plugin-dev toolkit pulls it out of a `.claude/plugin-name.local.md` file with one `sed` command:

```bash
FILE=".claude/my-plugin.local.md"
FRONTMATTER=$(sed -n '/^---$/,/^---$/{ /^---$/d; p; }' "$FILE")
```

The reference explains the three parts. `sed -n` suppresses automatic printing, so only explicitly printed lines come out. The address `/^---$/,/^---$/` selects the range from the first `---` to the second. Within that range, `{ /^---$/d; p; }` deletes the marker lines and prints everything else. Tomasz ends up with the field lines in the `FRONTMATTER` variable, ready for reading individual values.